**Q: We trace our Claude calls with OpenTelemetry from a Java service. Can I see why a request was refused in the traces, or do I have to add that myself?**

The client records it. Version 3.22.0 of the Anthropic Java SDK (anthropic-sdk-java), released on 2026-12-14, added the refusal category to the client's OpenTelemetry spans. A span is the record of an operation within a trace, so the category shows up in your tracing data. This was a client-side change in the SDK, so make sure your service runs 3.22.0 or later before looking for the category in your spans.